Forty branded iPhone apps for local theaters come out of one codebase, each with its own bundle ID, and the vendor would like to register them for direct Claude access in a single entry.

One entry isn't enough. With App Attest, which lets genuine iOS and macOS apps call the Claude API from the device, the registration is an app integration in the Claude Console. It holds an Apple Developer Team ID and one or more bundle IDs, up to 32. Forty apps therefore need at least two integrations.

How the vendor groups them matters later. Revoking an integration is permanent and covers every bundle ID in it, so cutting off one theater's app that way also cuts off all apps registered alongside it. The apps use App Attest through the beta Claude for Foundation Models Swift package, which requires the OS 27 betas.